**Design note: using Claude's adaptive thinking across models and clouds**

*Context.* A service handles a blend of quick lookups and difficult analysis, and it may run on more than one platform and Claude model.

*Decision.* The service uses adaptive thinking. Claude works out on each request whether reasoning is called for and how long it should run, with no token budget for the team to choose. Lookups stay fast and analysis gets the reasoning it requires. The same property fits agent steps whose difficulty varies.

*Platform coverage.* Adaptive thinking has stable status on the Claude API, Claude Platform on AWS, Amazon Bedrock, Amazon Bedrock (bedrock-runtime), Microsoft Foundry, and Claude Models on Google Cloud in both its Anthropic managed and Google managed forms.

*Data retention.* The feature is eligible for zero data retention (ZDR). Restrictions apply to Covered Models.

*Model coverage.* The supported IDs are `claude-fable-5-2`, `claude-mythos-5-2`, `claude-fable-5-1`, `claude-mythos-5-1`, `claude-fable-5`, `claude-mythos-5`, `claude-mythos-preview`, `claude-opus-5-6`, `claude-opus-5-5`, `claude-opus-5`, `claude-sonnet-5-6`, `claude-sonnet-5-5`, `claude-sonnet-5`, `claude-haiku-5-5`, `claude-opus-4-8`, `claude-opus-4-7`, `claude-opus-4-6` and `claude-sonnet-4-6`.

*Request convention.* Every call sets the `thinking` parameter as follows:

```json
{"type": "adaptive"}
```

Some models think by default and others think only when asked. Sending this value lets a single request shape serve both groups.

*Model-specific notes.* Claude Sonnet 5.6 can make mistakes in multistep calculations when told to answer directly, so any reduction in its thinking begins the conversation with the system prompt text from its prompting guide. Claude Opus 5.6 occasionally miscalculates by skipping steps on number-only requests at `low` or `medium` effort, so those prompts have it work the calculation out.